**Does the tool runner use message threads automatically?**

Yes. The beta tool runner in the Claude SDKs runs on a message thread, the beta feature that sends only new messages on later turns, without being asked. Switching this off is a choice you make at the moment you create the runner. A Java project does it through the builder:

```java
ToolRunnerCreateParams.builder().thread(false)
```

Go passes `BetaToolRunnerParams{DisableThread: true}`. TypeScript, C#, PHP and Ruby set `thread: false`, and Python gives `thread=False` to `tool_runner(...)`.